**Our worker gets restarted during deploys. What happens to a session created from Python in that gap?**

It waits. In Claude Managed Agents (beta), a `self_hosted` environment acts as a work queue, and a new session sits in that queue until a worker, the process on your infrastructure that serves the environment, claims it. Having no worker connected at creation time doesn't make the session fail.

With the Python SDK, the call needs the agent ID and the environment ID:

```python
client = anthropic.Anthropic()

session = client.beta.sessions.create(
    agent=agent_id,
    environment_id=environment_id,
)
```

A session created this way during your deploy gap remains queued, and your worker can claim it once it's connected again.